# Two Uses of HMAC-SHA256 in Zoom Team Chat Webhooks, Compared

The Team Chat webhook guide in the partner-built Zoom plugin for Claude computes an HMAC-SHA256 hex digest in two places. Both use the secret token, which the plugin's Node.js code reads from the environment variable `ZOOM_VERIFICATION_TOKEN`. They differ in input and purpose.

| | Signature verification | URL validation |
|---|---|---|
| Purpose | The server decides whether to accept an incoming webhook | Zoom verifies that the developer controls the Bot Endpoint URL |
| Input to the HMAC | `v0:{timestamp}:{JSON body}` | The `plainToken` in the payload of `endpoint.url_validation` |
| Use of the digest | Prefixed with `v0=` and compared with `x-zm-signature` | Returned to Zoom as `encryptedToken` |

For signature verification, the server takes `x-zm-signature` and `x-zm-request-timestamp` from the request headers, builds the message and accepts the request only on an exact match. The function `verifyZoomWebhookSignature(req)` does this. It throws 'Missing signature headers' when either header is absent and 'Invalid webhook signature' when the values differ:

```javascript
const crypto = require('crypto');

function verifyZoomWebhookSignature(req) {
  const signature = req.headers['x-zm-signature'];
  const timestamp = req.headers['x-zm-request-timestamp'];
  const secretToken = process.env.ZOOM_VERIFICATION_TOKEN;

  if (!signature || !timestamp) {
    throw new Error('Missing signature headers');
  }

  const message = `v0:${timestamp}:${JSON.stringify(req.body)}`;

  const expectedSignature = crypto
    .createHmac('sha256', secretToken)
    .update(message)
    .digest('hex');

  if (signature !== `v0=${expectedSignature}`) {
    throw new Error('Invalid webhook signature');
  }

  return true;
}
```

For URL validation, the digest leaves the server. The required response is JSON containing the original `plainToken` alongside `encryptedToken`, and the plugin's implementation sends it with HTTP 200.